`api_keys.update`, reached through `client.organization` in the Python SDK, modifies an existing API key through the Claude Admin API. Its positional argument is the key's ID, which starts with `apikey_`. Passing `name` renames the key, and passing `status="inactive"` deactivates it. The returned key includes `id`, `name` and `status`.

```python
client = anthropic.Anthropic()

api_key = client.organization.api_keys.update(
    "apikey_01Rj2N8SVvo6BePZj99NhmiT", status="inactive", name="New Key Name"
)

print(f"name: {api_key.name}")
print(f"status: {api_key.status}")
```